On Claude Haiku 4.5, a request may include the code execution tool, but the code that runs there cannot call the request's other tools, which is what programmatic tool calling involves. The Claude Models API expresses this split with two checks. Calling other tools from executed code is covered by the top-level `code_execution.supported`, which is `false` for Claude Haiku 4.5. Acceptance of at least one version of the tool, not necessarily all versions, is covered by `server_tools.code_execution.supported`, which is `true` for the same model.